The estimate came back too high. A nonprofit's grants platform had asked an outside law firm to read every grant-agreement summary that Claude Opus 5.6 produced through the Claude API during testing, and the quote covered thousands of documents. The developer wonders whether to drop lawyers from the test plan altogether.

Human evaluation still has a place in assessing a legal summarization prompt, at a smaller size. Legal experts can create the reference summaries, and they can also evaluate the quality of the summaries Claude generates. At scale this is expensive and time-consuming, so it is often done on a few summaries as a validation check before deploying to production.

The developer can ask the firm for references plus a review of a handful of outputs, and use ROUGE, BLEU, embedding similarity or LLM-based grading in the same empirical evaluation.